**I'm sketching the architecture for a Claude API agent that checks our loyalty points ledger, edits config files and looks things up online. One tool style for all three?**

Use three, one per job. The ledger is proprietary data with your own business logic, so it calls for a user-defined client tool: you write its schema and your code runs it. Editing files is a standard dev operation, which is what Anthropic-schema client tools cover. `text_editor` handles file edits, and the same family includes `bash`, `computer` and `browser` for shell, desktop and browser control. Your application still executes those. Looking things up online fits the server-executed tools `web_search` and `web_fetch`, which Anthropic runs. If you later need a code sandbox, `code_execution` is the server-executed option for that.